**Flicker in fullscreen Claude Code inside tmux**

Fullscreen rendering, the Claude Code CLI's research-preview display mode, is meant to remove flicker, yet redraws can still flash when it runs inside tmux 3.6-series or older releases. Two remedies exist: move Claude Code to a separate terminal tab with no tmux around it, or install the latest tmux. The cause is that those tmux versions lack synchronized output, a feature Claude Code checks for when it starts and relies on only if the terminal says it is available.